Breaking changes can arrive in a minor release of Anthropic's Rust SDK for the Claude API as long as its version is below 1.0, because the library is in beta. A team that moves the `anthropic` crate to a newer pre-1.0 minor version may therefore have code to adjust. The rules behind the crate's version numbers are Cargo's definition of semantic versioning, known as SemVer.